A contractor named Tobiah is moving a publisher's nightly token report to a new server. Before he asks the client for credentials, he wants to know what kind of account and key the job depends on.

The job calls `GET /v1/organizations/analytics/usage_report`, the legacy endpoint that reports token usage over time. Two conditions govern access to it. The organization has to be on a Claude Enterprise plan, and the request has to use an API key that carries the `read:analytics` scope. Tobiah therefore confirms that the publisher is a Claude Enterprise customer and asks specifically for a key with `read:analytics`, since that scope is what the endpoint requires.

He also notes in his handover that this report is legacy: any new integration should call `GET /v1/organizations/analytics/usage` in the Usage and Cost Analytics API.